Returning a Claude Tag Slack channel to Claude's default way of taking part means sending `automatic`, because null does not reset this setting. A channel with a stored mode refuses null, and a channel without one is left as it was. The reason is that a stored mode may be changed to another but can never be cleared. The setting is `reply_mode`, under `settings` on the `anthropic_beta_claude_tag_slack_channel` resource of the Anthropic Terraform provider.